**Claude Ship page: adding a later repository**

The Claude Ship page (**Organization settings > Claude Ship** on claude.ai), where PR Steward is set up for GitHub repositories, opens no dialog when a repository is added and others are already listed. By default, the new repository is set up for Code Review at every push, and Code Review is billed. To change the default, set when reviews run or turn off Code Review for that repository.